Designing a survey, gathering the answers and analyzing the results from inside Claude is the purpose of one of the plugins in the Claude marketplace. That plugin is SurveyMonkey, found at claude.com/marketplace/plugins/surveymonkey. Its marketplace page makes this claim: "Build surveys, analyze responses, and uncover trends in SurveyMonkey—right from Claude. Turn feedback into clear next steps without leaving your workflow."